Fifty to one hundred eval cases per user flow is the suggested starting point for a commerce agent. The best of them come from real failures, which is why people who witness those failures, in groups like Customer Care, Merchant Ops, Legal, Product, and Category Management, should help design them. Tricky new cases can be drawn from production transcripts, and coding agents can add further cases and adversarial variants. These recommendations are from Ali Shazal and Matthew Koen's September 2, 2026 Anthropic article, "A guide to the anatomy of effective commerce agents."